**I save my `page` value when a Compliance API transcript read hits a 503. Can a later run resume from it?**

Restart that session instead. On the messages endpoint for local sessions (sessions run on users' machines), page cursors expire 24 hours after the first page of the walk, a walk being one pass through a session's pages. The clock counts from that first page, however recently you received the saved cursor.

When you return to the session on a later run, send the request with no `page` parameter:

```text
GET /v1/compliance/apps/sessions/local/{session_id}/messages
```

Keeping the same cursor is right for short backoff retries within a run, such as after a "Try again shortly." 503.